**Filling a request field from disk without pasting**

Text that already lives in a file such as `prompt.txt` can be placed in a Claude API request by naming the file. The Anthropic CLI (`ant`) does the substitution in two places, the body read from stdin and structured flag values, whenever a quoted string begins with an at-sign, as in `system: "@./prompt.txt"`. This is an `@file` reference. Watch for nullable strings nested in an object: for some of them, `agent.system` on `beta:sessions create` included, a stdin body sends the path itself as the value.